**Decision guide: which Claude report answers the question?**

A Claude Console organization on the legacy Usage and Cost API has two endpoints: usage at `/v1/organizations/usage_report/messages` and cost at `/v1/organizations/cost_report`. They do not cover the same things, and some questions need a different API altogether.

**"What did we spend on tokens and web search?"** Call the cost endpoint. It breaks costs down at the service level for token usage, web search, and code execution, and it reports USD amounts as decimal strings counted in cents.

**"How much code execution are we paying for?"** This also belongs to the cost endpoint, where those charges sit under `Code Execution Usage` in the description field. The usage endpoint does not include code execution at all.

**"How much Priority Tier traffic do we have?"** Here the situation is reversed. Priority Tier is billed under a different model and the cost report omits it. Query the usage endpoint, group or filter by `service_tier`, and read the results whose value is `priority`.

**"What does each person cost us in Claude Code?"** Move to the Usage and Cost Analytics API, which is in beta, and call its cost endpoint with these query parameters:

```text
products[]=claude_code&group_by[]=actor
```

If the breakdown should follow API keys, group by `api_key_id` in place of `actor`. The Claude Code Analytics API is a second option that supplies per-user estimated costs together with productivity metrics.

For any brand-new integration, start with the beta Usage and Cost Analytics API, which offers more grouping and filtering dimensions than the legacy endpoints.